After a server has taken in a webhook from Claude Managed Agents, it needs to tell Anthropic that the delivery arrived. The HTTP response to the incoming POST carries that signal through its status code. A handler answering 200 and a handler answering 204 have both acknowledged the notification, because the requirement is a range: any 2xx status code counts as the acknowledgment.